**Surely if I drop the effort first, Claude Opus 5.5 will let me disable thinking? That trick worked on Claude Opus 5.**

It doesn't carry over. Claude Opus 5 accepts `OfDisabled` at effort `high` or lower, but Claude Opus 5.5 returns a 400 for it at every effort level, and the same goes for Claude Opus 5.6 and Claude Sonnet 5.6. Thinking is always on for those three models.

What you can change is how deep it goes. In the Anthropic Go SDK, leave the `Thinking` field of `anthropic.MessageNewParams` unset and lower `Effort`, which sits under `OutputConfig`. The starting point on these models is `medium`, so shallower thinking means picking a level below that. Lowering effort replaces the disable switch rather than unlocking it.